The Core Maintainers approved an engineer's Model Context Protocol (MCP) proposal, and he fears he must now ship it in every SDK. He does not: SDK implementations are not required for a Specification Enhancement Proposal (SEP) to reach Final.

For an accepted SEP, the author adds these to the same pull request:

- The specification prose
- The `schema.ts` changes with regenerated output
- A changelog entry
- Any required documentation edits (a deprecation has four prescribed edits)

The reference implementation is completed where it lives, which can be an SDK branch, a fork or a standalone repository. If the SEP is Standards Track (the type for new protocol features, implementations and interoperability standards) and has observable protocol behavior, its conformance scenario and `sep-NNNN.yaml` must also be merged.